Each morning at nine, Yusuf opens Claude Code and types nearly the same request: look over yesterday's changes and flag anything worrying. A calendar reminder nudges him, but on days packed with meetings he dismisses it and the review never happens.

Claude Code scheduled tasks replace the reminder. The trigger is a schedule instead of a person typing, and setup consists of picking a frequency. They are best for recurring automation, with daily reviews as a standard example.

Yusuf also chooses where Claude runs, because scheduled tasks are available in three places: the Claude Code CLI, Claude Code Desktop, or the cloud. He picks one of the three, sets a daily frequency for his review prompt, and the work then starts on schedule instead of waiting for him to ask.